**Three ways to start a Claude Cowork project**

A Claude Cowork project, a workspace tied to one stream of work, can be created in three ways, and the choice depends on where the materials already live:

- **From scratch:** the project starts empty, and the user adds instructions and context along the way.
- **From an existing folder on the computer:** that folder becomes the project's working directory.
- **From an existing project:** a project already built up in conversations with Claude serves as the starting point, and its instructions and knowledge carry over.